# Worked example: five meetings, four matches and one open question

A salesperson asks Claude in Chrome to log the day's calls in Salesforce. Claude reads Google Calendar, checks the attendees against Salesforce contacts, and begins with a status list of the five external meetings that it found.

| Time | Meeting | Salesforce match | Status |
|---|---|---|---|
| 9:00 AM | Intro call - Acme Corp | Sarah Chen (VP Ops) | Ready to log |
| 10:30 AM | Demo - TechStart | Marcus Johnson | Ready to log |
| 1:00 PM | Follow-up - Blue Sky | Rachel Torres | Ready to log |
| 2:30 PM | Pricing - Orion Systems | James Park | Ready to log |
| 4:00 PM | Discovery - NewCo | No match found | Needs input |

For Acme Corp, the salesperson types a quick summary: the company is weighing Competitor X, reports take 2 hours instead of 5 minutes, the decision comes by the end of Q1, and a technical demo is next. Claude shapes those notes into a draft log:

- **Subject:** Discovery Call - Acme Corp
- **Type:** Call
- **Related To:** Acme Corp - New Business
- **Description:** the discussion points, followed by next steps such as scheduling the technical demo with the operations team

NewCo is different, because no contact matches alex@newco.io. Claude offers three choices: create a new contact record, log the activity against the Account only, or skip the call. Once the salesperson chooses and supplies the other summaries, Claude shows the complete batch for final review before creating records.

The same conversation can update the opportunity with what the call revealed:

```text
For Acme Corp, move the opportunity to "Demo Scheduled" and update the close date to end of Q1. Add Competitor X to the competitors field.
```